Rampify, a Claude marketplace plugin for SEO and AI search visibility, turns its findings into feature specs that an AI coding tool can implement, and it links commits back to those specs. The change itself is made by the user or by the user's coding tool. Rampify then checks that change with its next scan of the site.